Before setting up video tools for her nonprofit's small communications team, a coordinator asks two practical questions: will anyone have to paste a secret key into a chat, and who pays for the processing? The listing for the VideoDB connector for Claude answers both. The connector uses browser sign-in, so no API key, the code string that software often uses to authenticate, is needed in chat. Processing uses the user's VideoDB credits. For the coordinator, that means setup is a matter of connecting a VideoDB account through the browser sign-in, and the video processing that Claude requests is drawn from that account's VideoDB credits.